**One red check, starting "Another organization's External Storage". Meaning? First step?**

An External Storage is Anthropic's record of a bucket. In **Test setup** for Enterprise Frontier Safeguards (beta) storage on Amazon S3, this single failure has two possible causes: another Anthropic organization has used part of your setup, or the bucket name is in use in a different AWS account. Storage destinations that belonged to a deleted organization can count as well.

Your first step depends on the AWS account's history. If another organization has used it, the account can stay. Confirm that what you deployed is the file the dialog gives you for this particular bucket, and then test again. If no other organization has used the account, you need a new bucket name, with its own key and roles.